**Asking for a count and nothing else**

Some applications need a bare figure from Claude, such as a count or a sum with no surrounding words, and they attach an instruction of their own to the question. A calculation error becomes possible unless that instruction leads the user message and the question comes afterward. Among Claude API models, this ordering guidance applies to Claude Sonnet 5.6.